An event planner organizing a trade show keeps six Claude chats open at once: one for the vendor list, one for the schedule, one for attendee emails, and so on. She spends half her morning clicking between them to see which one is waiting for an answer.

The new version of Claude projects, in public beta on Team and Enterprise plans, fits this kind of work. She describes everything that needs to be done in one conversation. Claude starts a thread for each piece of the job, runs those threads in parallel, and reports back with what needs her. When Projects is on for her organization, she begins by opening Projects in the sidebar on the web, in Claude Desktop, or in Claude Mobile and selecting "New project."